A museum's audio-guide backend can't get Claude API credentials with freshly issued tokens, yet the same tokens become acceptable after a short wait. The machine that signs them has a clock running two minutes fast.

Workload Identity Federation (WIF) checks a JWT's claims before exchanging it for a short-lived Anthropic access token. Three claims are required:

- `sub` must be present.
- `iat`, the issue time, must be present and not in the future.
- `exp`, the expiry, must be present and in the future.

Anthropic allows a 30-second clock-skew leeway on `exp`, `nbf` and `iat`. A two-minute drift puts a new token's `iat` well beyond that margin, so the museum needs to correct the signing machine's clock. At the other end, a token whose `exp` passed more than 30 seconds ago gets `401 authentication_error`.